Suppose an existing Claude Managed Agents agent needs MCP credentials that are spread over two vaults, the stores where Managed Agents keeps such credentials. One session can take both, because the vault argument is a list of IDs. The session also needs the agent, referenced by ID and version, and an environment. In the Claude PHP SDK (1.0.0+, beta namespace), everything goes to `$client->beta->sessions->create()`, with the vaults under `vaultIDs` and the agent wrapped in `BetaManagedAgentsAgentParams`.

```php
$session = $client->beta->sessions->create(
    agent: BetaManagedAgentsAgentParams::with(
        id: $agent->id,
        version: $agent->version,
    ),
    environmentID: $environment->id,
    asyncTools: ['type' => 'enabled'],
    vaultIDs: [$firstVault->id, $secondVault->id],
);
```